Anthropic's guide "Zero Trust for AI agents" treats input validation as an external filter placed in front of an AI agent. Its reasoning is that agents cannot reliably distinguish legitimate instructions from malicious payloads embedded in user input. Since the agent cannot be counted on to make that separation, the guide has the validation step reject suspicious content before the agent processes it.